A logistics company's engineer, Tomás, runs an agent that answers questions about shipments. Most sessions never touch the customs database, but a few do. He would rather not list every possible tool at the start, and he also wants to hold on to the savings that come from caching.

The mid-conversation tool changes beta for the Claude API fits his case. According to Anthropic's changelog entry of July 24, 2026, a conversation's tool list "no longer has to stay fixed." Tools can be added or removed between turns while the prompt cache stays intact, and Anthropic gives the consequence directly: "an agent can pick up a tool when a task needs it and keep the savings." Tomás can therefore add the customs tool on the turn where it becomes relevant, using a supported model and sending the `mid-conversation-tool-changes-2026-07-01` header with his requests.